During office hours a coordinator at a landscaping firm watches the crew-routing agent. After six, it keeps running alone. The developer must decide how the client replies when the agent holds an action for sign-off, and is considering values like "yes", "skip" or "later".

Claude Managed Agents (beta header `managed-agents-2026-04-01`) takes the reply as a `user.tool_confirmation` event whose `result` is either `allow` or `deny`. The choice should come from asking a person or from a rule that the developer wrote. When nobody is watching the run, the paused call should be denied, and a client should never answer `allow` to every paused call.

For this firm, the coordinator decides by day, and the evening reply posted to `/v1/sessions/$SESSION_ID/events` is:

```json
{"events": [
  {"type": "user.tool_confirmation", "tool_use_id": "sevt_abc123", "result": "deny"}
]}
```

Here `tool_use_id` is the `id` of the tool-use event that carried `"evaluated_permission": "ask"`.